Kofi's release script puts a letter in front of every number, producing labels like `v1.0`, and he would prefer not to rewrite it just to list his invoicing server. In the MCP Registry, which is in preview and holds Model Context Protocol (MCP) servers, a prefixed version such as `v1.0` is allowed in `server.json`. It is not among the recommended forms, though; those are semantic strings like `1.0.0`. Before keeping the prefix, Kofi should weigh how the registry sorts releases. It tries to parse each version as a semantic version, and whenever parsing fails it marks that version "latest". Having the script output `1.0.0` for the registry gives him the recommended format.